The draft that came back for Felix's API gateway proposal was usable, but it didn't sound like his team's documents. He also couldn't tell which paragraphs deserved the closest checking, so he reread everything with equal suspicion.

Two habits improve a design-doc draft from Claude Cowork. For the style problem, Felix drops an example he likes into the working folder, the folder Claude reads from, and Claude matches its structure and voice. For the review problem, he adds this to his prompt:

```
flag anything you're not confident about
```

The flags tell him where to look first when he reviews the draft.